**Faster startup for scripted Claude Code calls**

Scripts that call Claude Code can cut startup time by not auto-discovering CLAUDE.md, auto memory, Model Context Protocol (MCP) servers, subagents, custom commands, skills and your hooks. That stripped-down launch is bare mode, turned on with `--bare`:

```bash
claude --bare -p "query"
```

Claude can still run Bash and read or edit files in this mode, and `CLAUDE_CODE_SIMPLE` gets set. If a script needs particular skills, note the exception: those located in a directory given to `--add-dir` are loaded anyway.